Governance is the third of five decisions in a Claude Enterprise deployment, taken up after the organization has decided what Claude can reach. It deals with three types of customizations that change how Claude works: skills and plugins, projects, and organization instructions. These belong together because each one raises the same question at a different layer: how much of what one member sets up can reach other members of the organization.